**A chart request Claude can't fill, and edits that don't show up**

A user who asks Claude to place a chart on a slide in a Google presentation will find that this isn't supported. The same user may also notice that Claude's changes to the deck don't always show up live in the pane next to the conversation. Both are current limitations of Claude's live editing for Google Slides.